**One shared helper for tools in both calls?**

*I'm designing a small wrapper around the Claude C# SDK. Since creating a message and counting tokens both have a `Tools` property, I assume a helper returning `ToolUnion` items can feed both. Correct?*

That assumption doesn't hold, because the two properties share a name and have different union types. `MessageCreateParams.Tools` uses `ToolUnion`, while `MessageCountTokensParams.Tools`, the one passed to `client.Messages.CountTokens`, uses `MessageCountTokensTool`. Plan for your wrapper to produce the type that matches each call.

The difference matters only when you pass tools to token counting, and a count over messages alone never touches it. You also won't need to hunt for the affected lines, since the compiler tells you where the mismatch matters.